**Examples for complex output formats**

Examples, the sample input/output pairs used in one-shot and multi-shot prompting, are especially valuable when Claude needs to produce structured output. JSON objects and detailed reports are two typical cases. A prompt without examples can only describe the format in words. A prompt with an example shows exactly what good output looks like, for instance by placing a finished JSON object or a completed report inside `<ideal_output>` tags after the matching input in `<sample_input>` tags.